**Q: Quick check on types before I write a module around `anthropic_beta_organization_webhook`: the subscribed events come back as a set, and the URL is flagged sensitive. Is that right?**

Both points are right. In this data source from the Anthropic Terraform provider, `enabled_events` has the type Set of String and holds the event types delivered to the endpoint. The `url` attribute is a String marked Sensitive, and it contains the HTTPS URL that deliveries are sent to. Both attributes are read-only. `url` is the only attribute in the data source's schema that carries the Sensitive mark, and `enabled_events` is the only read-only attribute that is not a String.